**Keeping CRM records current and catching stalled deals**

CRM records fall behind when emails, calls and meetings aren't logged, and quiet deals can slip past unnoticed. Claude can update those records from that activity and point out the deals that have gone silent, working with tools such as Salesforce, HubSpot or Zoho CRM alongside Zoom, Gmail and Google Calendar. In Claude's Small Business plugin (Pro, Max, Ultra, Team and Enterprise plans), this skill is named `crm-autopilot`.